`[SME VERIFY: specific judgment call]` is the inline marker that the litigation-legal plugin, from Anthropic's claude-for-legal repository, attaches to a judgment requiring subject-matter expert review. The plugin's README lists a merit read, a significance tag, objection strength and privilege status as such judgments. SME here means a licensed attorney qualified in the relevant jurisdiction or area. The README says that the marker is used liberally and that anything judgment-heavy should carry it.